An exact match across three places is required by Anthropic's clinical-trial-protocol skill (anthropics/healthcare): the Synopsis table, the Statistical Analysis section produced in Step 4, and the table listing what the study aims to show must carry the same objectives and endpoints. That table gives each row an Objective, an Endpoint and a Justification. One row is primary, two to four are secondary, and one to three are exploratory where these apply. Claude writes it as the Objectives and Endpoints section, with a target of roughly 50 lines.